The organizer of an amateur football league wants to see each keystroke before an agent enters fixtures in a desktop scheduling program. Her developer works in TypeScript and already has an approval dialog, `askUser()`, that resolves to true or false.

The computer toolset in the Claude TypeScript SDK, which is in beta, accepts an async `confirm` option on the driver, here `MyDesktop`:

```typescript
import type { BetaComputerConfirmContext } from "@anthropic-ai/sdk/helpers/beta/toolsets";

const ASK_FIRST = new Set(["type", "key", "hold_key"]);

async function confirm(ctx: BetaComputerConfirmContext): Promise<boolean> {
  if (!ASK_FIRST.has(ctx.member)) {
    return true;
  }
  return askUser(`Allow the "${ctx.member}" tool with this input?\n${shown(ctx.input)}`);
}

const desktop = new MyDesktop(display, { confirm });
```

`ctx.member` names the tool and `ctx.input` holds its input; `shown()` is a helper in the developer's code that prepares that input for display. Calls to listed tools wait for the organizer's answer. Every unlisted tool is approved at once, including one the developer implements next season.